**Once a system has its role and tier in ai-inventory, it just looks up our EU AI Act obligations in a table, doesn't it?**

It doesn't. The ai-inventory skill in Anthropic's claude-for-legal repository (ai-governance-legal plugin) tracks role and tier, but it handles obligations in conversation, on the view that the article mapping is complex and changing. After any write, it has Claude say:

> Recorded. When you're ready to walk through obligations for this system, just ask — I'll do it in-conversation and flag where the AI Act article mapping needs your verification. I don't derive obligations from a table because the mapping is complex and changing.

The lawyer asks for that walk-through when ready and verifies the flagged mappings.